A moving company's quote assistant has an infrastructure pipeline that runs `terraform apply` on every merge. The team is retiring a Google Cloud bucket, and a developer's idea is to delete that bucket's `.tf` file so the pipeline forgets about it.

The bucket is customer-owned storage for Enterprise Frontier Safeguards (EFS, in beta), and the file is its setup file. The developer is right to worry about the pipeline, because a `terraform apply` of the file creates Anthropic's grants again. Deleting the file is the wrong cure. Without it, Terraform plans to destroy everything still in the state, and `prevent_destroy` no longer stops it.

The safe arrangement is to stop every pipeline from applying the file while keeping the file with its state. Removing Anthropic's grants comes later, once the Anthropic account team confirms that Anthropic has stopped using the bucket.